Branch-specific CLAUDE.md content is an option that Anthropic's guide "Scaling agentic coding across your organization" suggests considering under one condition: the project has significantly different development patterns across branches, such as feature branches and release branches. CLAUDE.md is the file that Claude Code automatically pulls into context when a new conversation starts, and a branch-specific variation reflects the current development focus.